**Need a short letter to opposing counsel. Does client-letter cover it?**

It doesn't. In the legal-clinic plugin of Anthropic's claude-for-legal repository, the client-letter skill writes routine correspondence to the clinic's clients and excludes anything addressed to opposing counsel or to a court. The skill explains the limit as "Different audience, different skill" and points to `/draft` or `/status court` for that work. A note telling your client that the clinic filed an answer fits client-letter, while a letter to the other side's lawyer or anything going to the court falls outside it, however short it is.